**Our people use Claude on the web, in the terminal and in Slack. Do we need a separate Inference hook for each one?**

One is enough. Inference hooks send governed prompts to your AI security server for an allow or deny verdict, and a single hook governs conversations in all Claude products in your Claude Enterprise organization. That includes, but isn't limited to, claude.ai, Cowork, Claude Code, Claude for Microsoft 365, Claude Tag, and Claude in Chrome. It applies on the web, in the desktop or mobile apps, in the CLI, and in Slack.

File checks, the beta capability that checks uploaded files, reach less far. They cover only some uploads on claude.ai, so they miss other uploads and other ways that content gets to Claude.